# Distributing plugins in third-party Claude Desktop deployments

A plugin passes through several stages on its way from a marketplace to a user's computer. Claude Desktop v20.24353.0 (2027-01-05) touched five of them for third-party (3P) deployments.

**Packaging.** For plugins from an organization's Git marketplaces, files stored in Git LFS began arriving only as placeholders, on every computer. A plugin that needs such a file must have it committed without Git LFS, and any pinned commit must be updated afterwards.

**Updating.** Marketplaces listed in Claude Code's managed settings began updating by themselves in Code sessions. An administrator who wants to prevent this either pins a commit or sets this on the entry:

```
"autoUpdate": false
```

**Scanning.** A security scan can block skills and plugins. The new setting `skillScanningAllowedFingerprints` lists the fingerprints of blocked items that the administrator chooses to allow. The user copies the fingerprint from the blocked item, and the administrator reads the item's files before adding it.

**Running.** The setting `isLocalDevMcpEnabled` changed. With the value `false`, the local MCP servers of plugins that the organization requires or installs for all users nevertheless began to start in Code sessions. Keeping them off takes a second setting, `allowedPluginMcpServers`, which also limits remote servers in Code sessions.

**Old copies.** On Macs, the release changed copies of plugins last used before January 15 to remain in `~/Library/Caches/claude-hostloop-plugins` until March 15. A user who had kept files inside a plugin's folder and now misses them should look in that directory.